Fast mode for Claude Opus 5 exists only on the Claude API, where it covers both Messages and Managed Agents. Claude Models on Google Cloud (Anthropic managed) doesn't offer it for that model. On the same platform, sending `speed: "fast"` to Claude Opus 4.6 returns a 400. Claude Opus 5.5, Claude Fable 5.2 and Claude Mythos 5.2 do have fast mode there. For every other model its status on this platform is unconfirmed, meaning not verified either way.